**Retrying when the refused request had no cache hits**

A request to Claude that read nothing from the cache and was then refused will commonly leave the developer without a credit token. This does not block the next step, because the retry simply goes out with no token attached. In the response, the situation shows up as a token field set to `null`. Zero cache reads is the most frequent reason for that value in fallback credit, the beta turned on with `fallback-credit-2026-07-01`.